Advice to "create a new Compliance Access Key" is unusable for some Claude Console organizations, because they have no way to create that key type. What they can do on the Claude Compliance API is query the Activity Feed, using a Console Admin API key (`sk-ant-admin01-...`) made while the Compliance API was enabled. The organizations in this position are those without a parent organization, known as standalone Claude Console organizations.